**A symlink sitting at Claude Code's temp path**

An attacker could place a symlink where Claude Code expects its private temp directory, such as `/tmp/claude-501` on macOS or Linux. To guard against that, Claude Code won't use a non-directory entry at that path and exits with code 1 at startup. Recovery means deleting the link itself while leaving whatever it points to untouched, then relaunching. You can recognize this case by the words `is not a directory` in the temp directory error on stderr.